**Finding Owkin in the Claude Code `/mcp` list**

To confirm that Owkin's Pathology Explorer agent is reachable from Claude Code, run `/mcp` and look at the claude.ai section of the list; selecting Show unused connectors at the end of that section is the step to take when the entry is missing. Earlier steps come first: connect Owkin in Claude, sign in to Claude Code with that same Claude account (`/login` switches accounts), and restart Claude Code. The entry being checked for is the Owkin connector.